`ToolSearch` is a built-in Claude Code tool that searches for deferred tools and loads them. It does this when the tool search feature is enabled. With tool search on, `ToolSearch` also handles the wait for MCP servers that are still connecting in the background, which is why the `WaitForMcpServers` tool shows up only when tool search is disabled.